Step 5 of the search order for eval-driven cost reduction on a Claude app, the final joint confirm, supplies the number to report. It tests the full combination of model, prompt and effort against the three adoption gates used for each single change: quality band, cost margin and predicted mechanism. Scores from the individual rounds are not the headline. The search makes three selections one after another, each on the data that chose it, and together they overstate the combined win.